**Does Anthropic train on commercial product data?**

Data that a customer generates with Anthropic's commercial products, for example Claude for Work or the Claude API, is not used to train Anthropic's models by default. An eligible organization can choose to make an exception for its Claude Code sessions and let Anthropic use them for service improvement and model training. The way to grant that permission is to join the Development Partner Program, which is entirely voluntary.